An engineering vice president at a manufacturer has seven months left on his Claude contract. He would prefer to pay for what his teams actually consume and doesn't want to wait until the term ends. His organization's settings show Standard and Premium seats.

His company has a legacy seat-based Claude Enterprise plan. At its next contract renewal it will transition to the usage-based single Enterprise seat model, in which a seat fee covers access and usage is billed separately at standard API rates. To migrate before the renewal, he reaches out to his Anthropic Contact or the Anthropic Sales team. Ahead of the move, the organization, group, and individual spend limits in Organization settings > Usage need a review, because afterward they count all usage and not just usage credits.